Before rolling Claude Code out to several hundred engineers, a capacity planner at a telecom company needs to know what limits traffic and whether he can pay a set amount rather than by use. Claude models on Google Cloud have quotas, which are per-minute limits on three things: requests, input tokens and output tokens. These limits apply for each model family and endpoint location, so he has to look at the particular family and location his teams will use. For the payment question, Google Cloud offers provisioned throughput, under which a customer pays a fixed fee for reserved capacity instead of pay-as-you-go. Both are native Google Cloud capabilities that Anthropic lists among the tools for tracking and controlling Claude spend.